# Company Research in the initiating-coverage Skill

Anthropic's GitHub repository anthropics/financial-services contains an equity-research vertical plugin, and one of its skills is initiating-coverage. Task 1 of that skill, Company Research, studies five things about a company: its business, management, competitive position, industry and risks. The task is fully independent, so a company name or ticker symbol is enough to begin. It ends in a Company Research Document of 6,000-8,000 words.

Task 1 divides its inputs into primary and secondary sources. Primary sources concern the company itself. Among them are the company website and investor relations (IR) pages, which supply investor presentations, press releases, product documentation and earnings transcripts from the last 2-3 quarters. Secondary sources describe the industry and the competition. They include competitors' websites and SEC filings, industry research reports from firms such as Gartner, Forrester and IDC, news articles and trade publications, market research reports, and the LinkedIn profiles of key executives.

From this material the task extracts a defined set of information. The basic facts are the founding date, headquarters and employee count. Revenue size and growth trajectory are recorded if they are available. The commercial picture consists of the product portfolio and pricing, along with customer segments and case studies. Management backgrounds and track records cover the people, while the outside view consists of the competitive landscape and market share, industry trends and growth drivers, and regulatory considerations.

Financial data is limited in scope at this stage. Task 1 takes only high-level financial metrics from the prose of the 10-K, a public company's annual SEC filing, and does not carry out a detailed financial extraction.